Floot, a Claude marketplace plugin for building and hosting websites and mobile apps, provides a live preview of the app being built. According to its listing, the preview updates while Claude works. Publishing is the user's step: the listing says, "you publish when it looks right," so the user checks the preview before deciding to release the app.